**Who reviews and who is recorded: oversight in an Enterprise Frontier Safeguards workspace**

Oversight of a Claude Platform workspace runs in two directions, and Enterprise Frontier Safeguards (EFS) changes both. This passage concerns companies approved to offer EFS to their own customers.

The first direction is review of the traffic. Anthropic Human Review is the process in which an Anthropic team looks at what safety monitoring finds. Enabling EFS switches it off, and it makes no difference whether the workspace was just created or has existed for some time. An Organization Admin can confirm the result in the Claude Console by opening the workspace's side panel on the Workspaces page. After a correct setup, **Case review by** shows either **My organization** or **My organization (approved user profiles only)**.

The second direction is a record of Anthropic's own access. Access Transparency logs the occasions on which Anthropic personnel access covered data. EFS turns it on for the workspace, and it stays on permanently. The record has two known gaps. For as long as 2 hours after activation, it might capture nothing. In addition, when EFS is enabled on an existing workspace that carries traffic, some requests can remain uncovered for the whole time they're kept. An existing workspace also follows a separate procedure, called Existing workspaces and Legacy ZDR (Zero Data Retention), in place of the creation steps.

One consequence of losing Human Review extends past the workspace boundary. Claude Code data sharing in the Development Partner Program ends when Human Review is turned off, and it ends for the entire organization. A single EFS workspace is therefore enough to stop that sharing organization-wide.